`pooled_budget` is set on the spend limits admin API of the Claude apps gateway and defines a pooled group budget. A pooled group budget is one monthly budget that the members of a group share. It applies on top of each member's own limit. Claude Code 2.1.316, released on October 31, 2026, added the feature.